**Five habits that break on-demand compaction**

On-demand compaction (beta) lets an application send Claude one request with the `compaction` parameter and receive a `compaction` block, a signed summary of the conversation. The following habits conflict with how the feature is meant to be used.

**1. Tidying the summary.** The block's `content` field is plain, readable text, which tempts developers to trim it or fix its wording. The block also carries a `signature` field, and future requests must contain the block exactly as the API delivered it.

**2. Keeping the old messages "just in case."** The block replaces what it summarizes. Remove those messages from the history, and Claude receives the summary in the spot they occupied.

**3. Appending the block at the end.** Its position is the first entry of `messages`, and the next turn comes after it.

**4. Dropping the beta after the first call.** The header `compact-2026-09-04` is required to obtain the summary, and it remains required on every subsequent request that carries the signed block. In the Python SDK it is written `betas=["compact-2026-09-04"]`. On Amazon Bedrock's `bedrock-runtime`, where the feature is available through the InvokeModel API, the beta travels in the request body.

**5. Stripping the system prompt and tools from the summary request.** Some teams remove the tool list out of fear that summarizing will trigger an action. It cannot: the summarization call reads tool definitions and never runs a tool. Send the system prompt and tools that the rest of the conversation uses.